A volunteer who handles communications for a neighborhood food bank wants Claude to work with the group's short links. He is not technical, and the last time he connected two services he had to dig through a settings page for a long secret string and paste it into a form. He asks whether this will be the same.

With the Linkly connector for Claude, it will not. Linkly is a link-management and analytics platform, and its connector authenticates when the user signs in with Linkly via OAuth, a sign-in method in which a person authorizes one service to access an account on another. There are no API keys to copy or paste. He selects "Add to Claude" on Linkly's Claude marketplace page and signs in with Linkly, and the connector then works within his authenticated Linkly workspace.